**`prompt-audit`: run it before any measurement you plan to keep**

`prompt-audit` is a procedure applied to a Claude app's existing prompt at the start of an eval-driven cost-reduction search. It is paired with a check of the request parameters against the current API surface. Both are completed before recording any measurement meant to be kept. The step is cheap and happens once, and it removes the noise that dated prompt content and legacy parameters would otherwise add to all later comparisons.